A support manager needs a small search option added to her team's internal dashboard and expects the request to wait in an engineering queue. At Firecrawl, a similar request took about three hours using Claude Tag, Anthropic's agent for team channels. Micah Stairs, Head of Support Engineering, asked Claude for a way to look up teams by their slug, a short text identifier, in his team's admin panel. Gaurav Chadha, a Developer Support Engineer, tested the pull request and found that generated default slugs needed to work too. Claude updated the same pull request. The change merged about three hours after the first request, and the request, test and edge-case fix all happened in one Slack conversation, Anthropic's case study reports.